Slide is the slack-gif-creator skill's concept for bringing an object from off-screen into position in a Slack GIF. In this Anthropic skill, the start position lies outside the frame bounds and the end position is the target location. The `interpolate()` helper from `core.easing` computes the positions in between, with `easing='ease_out'` for a smooth stop or `easing='back_out'` when an overshoot is wanted.

```python
from core.easing import interpolate

y = interpolate(start=0, end=400, t=t, easing='ease_out')
```